**A fallback retry that goes without its credit token**

One kind of manual retry after a Claude refusal takes three steps: omit certain messages from the outgoing request, send no credit token for redeeming fallback credit, and hold on to the omitted messages in your own history. The steps apply when the fallback model is Claude Sonnet 5 and the conversation contains content that this model doesn't support, namely `system` messages within `messages`.